**Q: If I pass `--dangerously-load-development-channels` once, the allowlist is off for the whole session, right? So anything I list under `--channels` gets through too?**

No. In Claude Code, the bypass applies entry by entry. During the channels research preview, every channel (an MCP server that pushes events into a session) must be on the approved allowlist to register, and the development flag exempts only the entries passed to that flag. Using it together with `--channels` leaves the `--channels` entries subject to the allowlist as usual.

A channel you are building isn't on the allowlist during the preview, so keep it on the development flag while you build and test, as in `claude --dangerously-load-development-channels server:webhook`. Don't use that flag for channels from untrusted sources.